The `marketing-monday` skill in Anthropic's Small Business plugin structures its one-page weekly growth brief in five parts:

1. **Headline**: the one thing that matters this week, in a sentence
2. **How growth performed**: the numbers, each with its comparison
3. **What customers said**: themes with verbatim quotes
4. **What changed around you**: competitor moves, observed and dated
5. **Do these three things this week**: exactly three, ranked by size of impact